A property-management firm wants an assistant that triages maintenance requests from tenants, and Deepa has a rough idea of what it must do but no names for the building blocks. She has been typing guesses into a search engine and finding scattered posts, none of which say whether a given capability can be used where her company runs Claude.

The Claude Platform page built for both of her questions is Features Overview, at `https://platform.claude.com/docs/en/build-with-claude/overview.md`. It lists the platform's features and gives two things for each: what the feature is for and where it is available. Deepa can go down the list matching each purpose to a need in her triage flow, then check the availability of every candidate before she commits the design to it.